`context.emailAPI.getEmailById(emailId)` fetches a single email inside an action handler, the function that runs when a user clicks an action in the email-agent demo of anthropics/claude-agent-sdk-demos. `context` is the handler's `ActionContext` argument, and the call is awaited. The TypeScript example `forward_bugs_to_engineering`, from the demo's Actions Specification (v2), tests the result straight away and returns a failure if nothing came back, before it uses the email in any way.

```typescript
const email = await context.emailAPI.getEmailById(emailId);

if (!email) {
  return {
    success: false,
    message: "Bug report email not found"
  };
}
```